An application that logs or displays what its advisor model recommended loses that text when its executor changes from Claude Opus 4.8 to Claude Fable 5.2. No plaintext option remains, because the new executor pairs only with `claude-fable-5-2` or `claude-mythos-5-2`, and each of those encrypts its advice. What the beta advisor tool delivers to the client in this case is an `advisor_redacted_result` block. Remove any code that expects to read its contents.